`prefix_mismatch_behavior` becomes the fix itself when a cause of preserved-thinking breaks on the Claude API has no append-only form, meaning the harness cannot avoid editing history already sent. The field decides how models such as Claude Mythos 5.1 handle thinking blocks that no longer match their conversation. Measure what the cause costs, pick `"error"` or `"drop_block"` for production, set the value explicitly, and log `input_transformations` or the 400 errors whichever you pick. One limit applies: `"error"` must not run in production while a measured cause remains unfixed.